**Q: What does the Claude Gateway Terraform example for Cloud Run actually set up?**

The example in `examples/gateway/gcp/terraform/` of the anthropics/claude-code repository covers the same scope as the `setup.sh` script beside it, namely sections 1–7 of the Claude Gateway on GCP walkthrough (https://code.claude.com/docs/en/claude-apps-gateway-on-gcp). In order, that scope is:

1. APIs
2. A service account and IAM
3. An Artifact Registry repo
4. A VPC with Private Services Access
5. Private-IP Cloud SQL running PostgreSQL 16
6. Secrets
7. Cloud Run with Direct VPC egress

The chain ends with the gateway's Cloud Run service. Terraform creates the Artifact Registry repo in the third step but does not build or push the gateway image into it.